`/remote-control`, also typed as `/rc`, is the command for turning on Remote Control inside a Claude Code CLI session that is already running. Remote Control lets claude.ai/code or the Claude mobile app connect to that local session, and the command carries over your current conversation history. An argument sets a custom session title. The `--verbose` flag is not available with this command.

```text
/remote-control My Project
```